**Worked example: a loan officer's session with nCino Mortgage LO MCP**

Suppose a loan officer has added the nCino Mortgage LO MCP plugin to Claude and wants to review the pipeline by conversation, without clicking through it. The plugin's listing names the supported work as searching and triaging loans, checking loan status and detail, reassigning loans, updating borrowers, and checking verification status. The pairings below match requests to tools by name.

1. **Survey the pipeline.** The officer asks which loans are in the pipeline, a request that matches `ncino_mortgage_list_loans`.
2. **Open one loan.** A question about a single loan's detail matches `ncino_mortgage_get_loan`. The other two loan tools are `ncino_mortgage_create_loan` and `ncino_mortgage_update_loan`.
3. **Look at applications.** Loan applications have their own set: `ncino_mortgage_list_loan_applications` and `ncino_mortgage_get_loan_application` for reading, and `ncino_mortgage_create_loan_application` and `ncino_mortgage_update_loan_application` for writing.
4. **Update a borrower.** The officer can look borrowers up with `ncino_mortgage_list_loan_borrowers` or `ncino_mortgage_get_loan_borrower`, and a change matches `ncino_mortgage_update_loan_borrower`.
5. **Add and welcome a borrower.** A new borrower matches `ncino_mortgage_create_loan_borrower`, and the welcome email matches `ncino_mortgage_send_borrower_welcome_email`.

If any request in the session involves a destructive action, it does not run straight away. The plugin flags such actions, and Claude prompts the officer to confirm first. The listing presents this as the way that compliance controls stay intact.